A nightly job that writes product descriptions for an online furniture shop sometimes runs slowly, and its developer has scattered `print` statements around each Claude API call. The prints show only his own code, so he still can't see anything from the library.

The Anthropic Python SDK has built-in logging, switched on by an environment variable. Setting `ANTHROPIC_LOG` to `debug` enables it, and `info` is the other value. With the job saved as `nightly_job.py`, he runs:

```bash
ANTHROPIC_LOG=debug python nightly_job.py
```

Running with `ANTHROPIC_LOG=info` works the same way. Because the switch lives in the environment, the calls to `client.messages.create` stay as they are. The SDK emits its logs through Python's standard `logging` module, so he works with them using the same module that Python programs ordinarily use for their own log output.